**Q: My Claude Code container already drops capabilities and has no network. What else can limit the damage from an escape or from neighboring containers?**

Two more Docker options harden a container for Claude Code or an Agent SDK agent. `--userns-remap` maps the container's root user to an unprivileged user on the host, which limits how much harm a container escape can do. Plan for the fact that it requires configuring the Docker daemon. `--ipc private` addresses the neighbors: it isolates inter-process communication to prevent attacks that cross from one container to another.